**After a lot of generations, my impression is that Nano Banana 2 holds a face better up close than in head-to-toe shots. Does QuickDesign's guidance agree?**

It does. The QuickDesign skill, from the `quickdesign` plugin in anthropics/claude-plugins-community, lists identity drift on full-body shots among the failure modes of Nano Banana 2. According to the skill, the model is strongest at tight selfie crops, and full-body wide shots can drift on face details, so the person in the output may stop matching the reference photo closely. Its advice follows from that: when identity fidelity is critical, prefer a half-body or selfie composition over a full-body one.